Code that an agent runs may need public package registries or code hosts even while its sandbox uses `limited` networking. Claude Managed Agents (beta) handles this in the environment configuration: keep the networking type at `limited` and allow package managers. In the Python SDK, the `networking` value given to `client.beta.environments.create` within `config` is `{"type": "limited", "allow_package_managers": True}`. The access to those registries and hosts comes from `allow_package_managers`.